**Building a custom agent on Claude Code's tools**

A team with a workflow of its own may want a purpose-built agent and may want to decide how that agent is orchestrated, which tools it can access, and what permissions it holds. Such an agent can draw on the tools and capabilities of Claude Code. The recommended way to build custom agents of this kind is the Agent SDK.